If privacy impact assessments (PIAs) generated by the `privacy-legal` plugin from Anthropic's claude-for-legal repository come out in a generic structure, a missing seed PIA explains it. PIA format is drawn from the seed document handed over during setup, and the generic structure is what the plugin uses when that document was never provided. Re-running setup with a reference PIA corrects the format, and the setup command is `/privacy-legal:cold-start-interview`.